A developer has written a long list of instructions for the model behind his app, and the model keeps skipping some of them. Each miss means he fixes output by hand. He asks whether any team has compared how closely different models stick to such rules.

Gambit Robotics, which makes an AI kitchen device, made that comparison when choosing a model. According to Anthropic's Gambit Robotics case study, Claude followed 10–15% more prompt rules than the other models Gambit tested, while keeping response times fast. Prompt rules are the instructions that a team writes into the prompt it gives the model. The case study says the result was fewer hallucinated steps, more consistent output and less manual correction. The figure comes from Gambit's own testing and is relative to the models Gambit tried.